**Decision Guide: Agent or Session in Claude Managed Agents?**

Two objects in Claude Managed Agents can hold settings. An agent (`/v1/agents`) is a stored, versioned definition of capabilities and persona. A session (`/v1/sessions`) is one stateful interaction with such an agent. The questions below sort each item into its place.

**Does the item describe what the agent is or can do?** Put it on the agent. This covers the model, system prompt, tools, MCP servers and skills.

**Is it a one-off change to `model`, `system` or `tools`?** Override it on the session. Those three are defined on the agent object, and a session-level override lasts for that session only. A team trying a different system prompt for a single run can take this route.

**Is it material that the agent will work on?** Attach it to the session. Files, repos and memory stores are session resources, and they are attached at startup.

**Does it identify credentials for an MCP server?** The session carries vault IDs, which reference MCP credentials. Note the split: the MCP servers are listed on the agent, while the credential references come with the session.

**Is it part of the exchange itself?** The conversation belongs to the session, as an event stream flowing in and out.

**Could session overrides replace the agent entirely?** No. Sessions refer to an agent by ID, so the agent has to be created beforehand, and `POST /v1/agents` is the first call in any flow.